**Quick one on MCP elicitations in Bedrock Managed Agents: when is it `decline` and when is it `cancel`? And does either one kill the link?**

Pick by what the person did. Send `decline` when the person says no, and `cancel` when the person leaves without choosing. Either value goes in the `type` of the `response` object of a `user.mcp_elicitation_response` event, sent with the beta Send Events endpoint on Amazon Bedrock:

```json
{
  "type": "user.mcp_elicitation_response",
  "mcp_elicitation_id": "sevt_example",
  "response": {"type": "cancel"}
}
```

Neither value kills the link. No answer disables the link or takes back a consent, and the same holds for an interrupt, an archive or a delete.